Marta manages DNS for a small agency. A developer handed her a line of text and asked her to add it so he could publish a server to the official MCP Registry, which is in preview. Out of email habit she put it under `_mcp-auth.example.com`, and his login failed with a generic signature error.

DNS authentication for the MCP Registry relies on a TXT record that sits on the apex of the domain, such as `example.com`. Placement is SPF-style, not DKIM-style, so the registry does not see a record under a selector like `_mcp-auth` or `_mcp-registry`.

Marta adds the generated TXT record at the apex through her DNS provider's control panel. Propagation may take several minutes, and the developer runs `mcp-publisher login dns` only once it has finished. When keys are rotated, the previous record must be removed from the apex, because a stale one is tried first and makes verification fail.